The Faraday connector for Claude, which lets Claude operate an account on the Faraday customer context platform, supports data ingestion. Claude can bring in customer, order and event data by wiring up two kinds of Faraday resources. Connections link to warehouses, cloud storage, SaaS sources and hosted CSVs. Datasets map the columns of the source data into per-person Traits and event Streams.